# Questions and answers: inspecting a Claude Messages API response in Python

**What should a diagnostic print first?**
With the Anthropic Python SDK, start at the top level: `response.id`, `response.stop_reason`, `response.model` and `response.content`. In the Claude Cookbook weather example these showed `msg_011Cfdj5KspNpopEXyAhbhct`, `tool_use`, `claude-sonnet-5-5` and a list of three blocks.

**How does code tell the blocks apart?**
Every block has a `type`, and the attributes available depend on it:

```python
for i, block in enumerate(response.content):
    print(f"\nBlock {i + 1}: Type = {block.type}")
    if block.type == "thinking":
        print(f"Thinking content: {block.thinking[:150]}...")
        print(f"Signature available: {bool(getattr(block, 'signature', None))}")
    elif block.type == "text":
        print(f"Text content: {block.text}")
    elif block.type == "tool_use":
        print(f"Tool: {block.name}")
        print(f"Tool input: {block.input}")
        print(f"Tool ID: {block.id}")
```

Thinking blocks offer the reasoning text and a signature, text blocks offer the visible message, and tool_use blocks offer the tool's name, its input and an ID.

**What did that loop print for the weather request?**
Claude Sonnet 5.5, running with adaptive thinking and `"display": "summarized"`, had been asked whether a Paris dinner should move indoors. Block 1 was thinking, with a signature present. Block 2 was text describing the conditions it meant to check. Block 3 requested the `weather` tool with `{'location': 'Paris, France'}`.

**Why are there two kinds of ID in the output?**
The `msg_...` value names the whole response. The `toolu_...` value, `toolu_014FismJG9gGgQfUSw9WVjGs` in this run, names one tool request inside it.

**What if the thinking text prints empty?**
On Claude Sonnet 5.5, `display` defaults to `"omitted"`, which yields thinking blocks with empty text. Passing `thinking={"type": "adaptive", "display": "summarized"}` returns a summary to print.